Zero data retention (ZDR) offered to end customers changes the order of work for linking cloud accounts in Anthropic's Verification Portal. A company with that offering contacts its Anthropic account team first, and plans how it will separate eligible traffic. Both come before linking anything, whichever cloud account is involved.